**Isolating Claude Code tasks that touch the same files**

When parallel tasks need to change the same files, isolate them by giving every Claude Code session a private copy in a separate git checkout. Sessions you start yourself can each have one, as can subagents. Background sessions sent out from agent view, a research preview, relocate into theirs ahead of any file edit. These checkouts are worktrees. They are a supporting tool only and do not launch agents.